Migrating off a Model Context Protocol (MCP) feature takes two steps: SDK maintainers ship migration support, and downstream implementers adopt it. With the six-month release cycles that MCP maintainers discussed at their NYC meeting on March 31, 2026, giving each step one cycle adds up to a year. That fit is part of the case for the twelve-month minimum deprecation window, which covers at least two such cycles, in SEP-2596, the Specification Feature Lifecycle and Deprecation Policy created 2026-04-17.